**Timing a disconnect when live traffic still bills the customer**

An engineer on a restaurant menu translation service wants to clean up one client's account on Friday afternoon. Her plan is to disconnect the client, then reconnect on Monday, assuming that the client keeps paying for its Claude requests over the weekend.

That assumption is wrong. The service uses Linked billing in Claude Platform OAuth, a beta, where a connection ties the client's Claude organization to a user profile in the service's organization. Ending that connection is called unlinking, and it stops new requests that bill the customer.

Billing returns only after two things happen: the customer approves the app again, and the app exchanges the code from that new approval. The approval alone isn't enough. In her plan, new requests that bill the client would be refused from Friday until that exchange takes place.